**Q: I'm new to this and a bit nervous. If I use the Workday Developer Agent plugin for Claude Code, I still get to see and approve edits to my Extend app, don't I?**

You do. When Claude delegates a Workday Extend task through the plugin, the Workday Developer Agent runs in the Developer Agent panel in your IDE, which is VS Code or Cursor. That panel shows the live session as the agent works, and it is where you approve or reject every gated edit. After the agent's work, Claude gives you a summary of what changed.